**Spotting risky uploads and prompt injection in Claude usage**

Knowing exactly which sensitive attributes a risky file contains, at the moment it is uploaded to Claude, is what BigID provides, together with a view of every file shared with Claude. Detection of prompt injection, policy violations and sensitive-data exposure across Claude Enterprise chats, files, connectors and projects comes from Akto. Both vendors appear among the available Claude Compliance API integrations.